**Q: So once I have the three-level English plan from Claude's differentiation skill, is that the end of it, or is there a follow-up?**

There is a follow-up. Anthropic's `k12-lesson-differentiation` skill, in its English language arts reference, tells Claude to prompt the teacher for formative data after generating the tiered plan:

> "Do you have any reading data — ORF scores, running records, a phonics screener, or writing samples — that could help me target the right scaffolds? Even informal notes on where students got stuck would help."

ORF stands for oral reading fluency. Claude is also told to adjust this prompt by grade band: for K–5 it names ORF scores, running records or phonics screener results, and for 6–12 it names exit ticket results or writing samples.